Claude for Manufacturing's daily-production-report skill has a fixed rule for an OEE component that falls outside 0–100%. The components are availability, performance and quality, which multiply to give OEE. When one is out of range, the skill's OEE reference tells Claude to "Report the value and the likely denominator cause. Never clamp". Clamping would mean capping the value at the edge of the range. An availability of 118%, for instance, is reported as 118%, because it is a finding about the schedule definition.